Forty-eight hours to respond to Anthropic's alerts and 7 days to report back are the limits for some companies in the Enterprise Frontier Safeguards beta. Among them, those that applied in the Verification Portal must also keep a security contact reachable 24/7 for the alerts. To know whether these limits apply to you, check whether your company, on accepting the terms, confirmed the program requirements.